Earlier in a chat, a product lawyer at a fintech startup mentioned in passing that her company falls under a banking regulator. Now she is setting up a regulatory monitor and wonders whether that remark, or things she told Claude months ago, will quietly end up in its settings.

Under the cold-start-interview skill of Anthropic's regulatory-legal plugin (in the claude-for-legal repository), they should not. The skill builds a fresh professional profile from the user's answers only. It tells Claude not to read her personal Claude history, her other conversations, or the CLAUDE.md file in her home directory. Her earlier mention of the regulator is in the same conversation, so Claude is to ask before using it. The rule is that nothing gets folded into the configuration unless she types it or approves it.